**What on screen tells me the EFS bucket selection really took, and what if it looks wrong?**

Open the Workspaces page in the Claude Console and look at the workspace's side panel. For Enterprise Frontier Safeguards (EFS, in beta), a save with your Google Cloud Storage bucket worked when **Case review by** reads **My organization**. Saving turns Anthropic Human Review off, and that can take up to 2 hours.

Should the field read anything else, open the workspace on the Data retention page and click **Save** again, even though you've changed nothing. If you can't save again, or the field still doesn't read **My organization**, contact your Anthropic account team before you send real traffic to the workspace.